The policy-monitor skill of the privacy-legal plugin, published in Anthropic's claude-for-legal GitHub repository, applies a HIPAA check when the regulatory footprint describes a covered entity or business associate. The comparison document is the Notice of Privacy Practices (NPP), 45 C.F.R. § 164.520. Outputs get flagged when they imply new uses or disclosures, new routine categories, or changes to patient-rights mechanics. The skill treats a business associate agreement (BAA) with a new subcontractor flowing PHI (protected health information) as a gap if the NPP has had no matching refresh.